**Total beginner. Do I start at Anthropic's site or at Google's to get Claude billed through my Google Cloud account?**

Start at Google's. For Claude Models on Google Cloud (Anthropic managed), the first step is a subscription in Google Cloud Marketplace:

1. Go to https://console.cloud.google.com/marketplace.
2. Find the listing named **Claude Models on Google Cloud (Anthropic managed)**.
3. Click **Subscribe** and finish the purchase flow. This requires permission to purchase in Marketplace on your billing account.
4. Go back to the listing and click **Manage on Console**.

That last button takes you to the Claude page in the Google Cloud console, where the rest of setup continues. One caution: if your company has an existing discount, talk to your Anthropic or Google Cloud account representative before subscribing, because discounts can't be applied to past usage.